In the Usage and Cost Analytics API, `group_by` has room for five dimensions, and the beta project groupings (header `analytics-usage-cost-2026-08-24`) are counted unevenly: `claude_project_id` takes one place, while project tags take none. The request below therefore uses two of the five. It also has to send `ending_at`, the end of the range, because `model` is another dimension added to a project grouping.

```
group_by[]=claude_project_id
group_by[]=model
group_by[]=tags.claude_project[cost_code]
```